The previous version of a stamp-appraisal service's agent stack won't start, and its developer is tempted to keep retrying. He needs a clear signal for when to give up on that route.

For self-hosted Claude Managed Agents, the signal is the log message `cannot downgrade`. It ends the redeploy, and the rollback continues by restoring a database backup.

On Kubernetes, he looks for it in the output of `kubectl -n cma-server logs job/$server-migrate`, where `$server` is the server Deployment's name. If it's there, he waits for Helm to fail before moving to the restore. On Docker Compose, he checks `docker compose logs` after `docker compose up --build -d` fails, and stops there if the message appears.

An old release that refuses the database leaves it unchanged. The restore loses everything written since the backup started.